`google-analytics-4` and `google-search-console` are two skills in the Windsor.ai for Organic Traffic plugin for Claude. The first analyzes Google Analytics 4 (GA4) data for a website or app through Windsor.ai, including sessions, users, new users, engagement and conversions/key events. The second analyzes a site's organic Google Search performance from Google Search Console, such as clicks, impressions, CTR (click-through rate) and average position.